Nothing on the platform holds a multi-agent run back until a person approves it. An application built on Claude Managed Agents (beta) therefore cannot count on a confirmation gate existing before many agents begin working in the background. What you can do is tell the agent to lay out each phase and its agent count and then pause for your go-ahead. Treat that as a request the agent is given, because starting a workflow run under dynamic workflows (`multiagent_20261001` type, not offered on Amazon Bedrock) involves no approval step.